Retention of current-turn thinking is uniform across Claude models on the Claude API. During a tool loop, which is a single assistant turn spread over several requests, thinking from the turn's previous requests is kept in the context whether the model is Claude Fable 5.2, Claude Sonnet 4.6 or any other that supports thinking. One warning applies: if the `thinking` setting changes between a tool call and its result, the API serves that request with thinking off and can strip thinking blocks that would leave the turn invalid.